**I've got a little dictionary where I save notes after each session and paste them into the next session's first prompt. It works okay! Any reason to switch?**

That pattern is sound, and it looks roughly like this in Python:

```python
preamble = "\n".join(f"- {k}: {store.load(k)}" for k in store.keys())
```

Its weakness is that you are the one deciding what to save and when to load it. The model is better positioned for that job, because it knows mid-reasoning which facts matter and when it needs to recall them. The Claude API's `memory_20250818` tool moves those decisions to the model, which chooses what and when to save as part of its tool-use loop. You still implement the file backend, but you no longer have to pick the notes by hand.